**Q: So my strobe-style background ran for a bit in Claude Desktop's Code tab and then froze to the still image. Now even my other mod's animation won't start. Did I break something?**

What you describe matches a pause that the app imposes. After the Claude Desktop app stops a shader (the GPU code behind an animated backdrop) for flashing or for running too slowly, it starts no shader for up to five minutes. The stopped shader can come from any Claude Code mod, which explains why your second mod shows only its `Svg` too.

Fix the cause first. For flashing, keep large changes in brightness or color under three a second. For a slow shader, simplify it. Then wait five minutes and start a new session.